**A friend swears she sent me a Claude gift subscription, but there's nothing in my inbox. What now?**

Look in your spam or junk folder first, in case the redemption email for the Claude gift subscription is there. If you still can't find it, go back to your friend and ask her to confirm the email address she used for you, or to resend the gift link. Once you have the email or link, open it on the web, click "Redeem your gift," sign in to your Claude account or create one, and confirm. If the gift went to a different address of yours, that's fine, because any Claude account can redeem it regardless of which email received it.